**The `type` parameter of Zoom's list-meetings endpoint**

`type` is the query parameter that selects which meetings Zoom's list-meetings endpoint (`GET /v2/users/me/meetings`) returns. The meeting-lifecycle example in the partner-built Zoom plugin, kept in anthropics/knowledge-work-plugins, lists three values for it. `scheduled` covers future meetings, `live` covers meetings that are currently active, and `upcoming` covers meetings within the next 30 days. The plugin's own listing code uses `scheduled`.

```bash
curl "https://api.zoom.us/v2/users/me/meetings?type=scheduled&page_size=30" \
  -H "Authorization: Bearer ACCESS_TOKEN"
```